Large and small models have different jobs in a Claude Managed Agents (beta) multiagent research session. The large model, running as the coordinator (the agent that delegates), spends its tokens on planning, checking and synthesis. The small model runs as a worker agent and handles the bulk reading. The split follows from what delegated research consists of: mostly searching, reading and extracting, which consume many input tokens while demanding little hard reasoning.